**Q: I've run estimating teams for years, and the argument is always about what exactly somebody approved. What does the claude-for-manufacturing intake form record once a bid decision is made?**

Whenever `bid_decision_state` is anything other than `draft`, meaning an estimator has set it to `confirmed` or `declined`, the intake form contract requires three more fields. `bid_decision_by` names the estimator. `bid_decision_at` is a timestamp with zone. `bid_decision_basis` holds the recommendation the estimator ruled on, for the inquiry and per line, as it stood at `bid_decision_at`.

A fourth field, `bid_decision_reset`, covers lapsed confirmations. If re-scoring changes the recommendation after an estimator confirmed it, the confirmation lapses, and `bid_decision_reset` records what changed and when.